How Replit evaluates and improves its agent was the subject of a talk at Code with Claude, Anthropic's event in San Francisco. Two people took part. The speaker from Replit was Michele Catasta, the company's President & Head of AI, and the participant from Anthropic was Hannah Moran. Their session carried the title "Evaluating and improving Replit Agent at scale."